**How to check whether payroll is covered with plan-payroll**

The plan-payroll skill comes with Anthropic's Small Business plugin. In Claude Code the plugin installs with two commands:

```bash
claude plugin marketplace add anthropics/knowledge-work-plugins
claude plugin install small-business@knowledge-work-plugins
```

1. **Describe the worry.** The skill is intended for whenever payroll is on an owner's mind. Phrases such as "will I have enough to pay the crew," "can I make payroll," "payroll is due Friday," "I need to run payroll but money is tight" and "plan payroll" all point to it.

2. **Set the window if the defaults do not fit.** The `--horizon` argument is the forecast window in days. It accepts 30, 60 or 90, and its default is `30`. The optional `--payroll-date` argument names the date payroll runs; without it, the next scheduled pay date is used.

3. **Let the forecast run.** The skill has Claude pass the horizon and the payroll date to a second skill, cash-flow-snapshot. That skill returns a 30/60/90-day forecast, named risk flags, a chat summary and an XLSX file. The forecast math, the confidence bands and the CSV fallback all belong to cash-flow-snapshot, and plan-payroll is told not to rebuild them.

4. **Read the verdict.** It should come first, in one line, and take one of three forms: covered, tight, or short by a named dollar amount on a named date.

5. **Answer the gate.** When payroll is comfortably covered, Claude is instructed to ask whether to skip collections and go straight to the run. When there is a gap, Claude is to present it and wait for an explicit "see what we can collect" before it begins the collection step.